**Rescuing commits when a person ends a session**

Archiving a session, deleting it, or releasing its runner through the session's menu can each leave commits unsaved in a Claude Code self-hosted environment (Team and Enterprise plans, public beta). The safeguard is a `post-session` hook that pushes `HEAD` to a rescue branch. A hook that pushes only after making a snapshot commit isn't enough; it has to push when there are no uncommitted changes as well. You need this hook because, in these three cases, the push from `--push-outcome-on-release` is not dependable.